**Q: Say a support agent looks up a customer's order history while troubleshooting a technical fault. Keeping the whole history in view can only help it, surely?**

Anthropic uses that very scenario to illustrate the opposite. In "Building multi-agent systems: When and how to use them" (January 23, 2026), the example is a customer support agent that must retrieve order history while diagnosing a technical issue. A single agent ends up reasoning about the fault while carrying 2000+ tokens of irrelevant order history, which dilutes attention and reduces response quality. In the multi-agent version, a separate order lookup agent processes the full history and extracts a summary. The main agent then receives only the 50-100 tokens it needs. Anthropic presents the example under the heading of context protection.